One Java change on the way to Claude API version `2026-10-21` alters a method name and leaves the result alone. Code written for v2 of the Claude API Java SDK may ask an `AnthropicBackend` for its base URL through `getBaseUrl()`, which the next major version drops. You get an identical value from the method that takes its place, `baseUrl()`.

```java
// backend is an AnthropicBackend
backend.baseUrl();
```